Queries and results reach a streaming client through different event types when Claude uses the web search tool in the Messages API. The query is a delta: a `content_block_delta` at the `server_tool_use` block's index, with type `input_json_delta` and the JSON in `partial_json`. The results are already present when their block opens:

```sse
event: content_block_start
data: {"type": "content_block_start", "index": 2, "content_block": {"type": "web_search_tool_result", "tool_use_id": "srvtoolu_xyz789", "content": [{"type": "web_search_result", "title": "Quantum Computing Breakthroughs in 2025", "url": "https://example.com"}]}}
```

The link to the originating call, `srvtoolu_xyz789` here, is the `tool_use_id` field.